A university lab's Python app has Claude write experiment protocols into a tool, and the developer wants each step to show on the bench screen as it is composed. She expects that unbuffered delivery will mean learning a new event format.

It does not. Fine-grained tool streaming on the Claude API, switched on with `"eager_input_streaming": True` on the tool, uses the same Streaming messages events as standard tool use. Inside the Python SDK's `client.messages.stream(...)` block, where `stream` is the object that the block yields, each fragment is an event of type `input_json` with its text in `partial_json`:

```python
fragments = []
for event in stream:
    if event.type == "input_json":
        print(event.partial_json, end="", flush=True)
        fragments.append(event.partial_json)
```

Joined in order, the fragments form the full tool input. They are unvalidated, so the joined string may not be valid JSON.